The Superclock plugin for Claude, which sets real iPhone alarms from a conversation, includes three skills: `superclock-alarms`, `superclock-cannot-do` and `superclock-onboarding`. The first handles alarms, timers and app time limits. The second states what Superclock cannot do, and the third covers setup. A connector named Superclock is included in the plugin as well.